A construction project coordinator wants a repeatable routine for producing her crew's weekly status note with Claude, so that nothing gets skipped from one week to the next.

Anthropic's anthropics/skills repository gives a four-step workflow in the internal-comms skill's guide to 3P updates, where 3P means "Progress, Plans, Problems." The first step is to clarify scope by confirming the team name and the time period, usually the past week for Progress and Problems and the next week for Plans. The second is to gather information, using available tools or asking the user directly. The third is to draft the update following the guide's strict formatting guidelines. The fourth is to review it, making sure it is concise, meaning 30 to 60 seconds to read, and data-driven. The coordinator can run the same four steps each week.